When a script reports more failures and fewer passes than an administrator sees on the Security posture page, a likely cause is a Completed attestation in effect on an automatic control whose check fails: the page says Passed, the API rates it `failed`. When both the passed count and the total are lower, omitted controls can explain it. A mismatch can also come from separate evaluations, since page loads and requests each re-evaluate every control, and a setting may change or fail to be read for just one. All three apply to the Compliance API's `GET /v1/compliance/organizations/{organization_id}/security_posture`.